**Reference card: the timing numbers in Workload Identity Federation**

With Workload Identity Federation, a workload presents a JWT from its identity provider (IdP) and receives a short-lived Anthropic access token for the Claude API. A federation rule decides which JWTs may act as which service account. Five numbers govern the resulting token.

**3,600 seconds.** This is the default for the rule's `token_lifetime_seconds`, the first ceiling on the token's life. The Claude Console's **Connect workload** wizard prefills 600 instead.

**Two times.** The second ceiling is double whatever lifetime the presented JWT has left. It exists so that the Anthropic token cannot outlast the upstream identity by more than a small margin. The lower ceiling applies: under a 3,600-second rule, a JWT with 1,000 seconds left produces a 2,000-second token.

**60 seconds.** No minted token lives for less than this. A JWT 15 seconds from expiry would give 30 seconds by the doubling formula, so the floor raises the result to 60.

**120 seconds before expiry.** The Anthropic SDK, which caches the token, makes its advisory refresh here by attempting a new exchange. An unreachable token endpoint is tolerated at this stage. The SDK goes on sending the cached token, which remains valid for roughly 90 more seconds.

**30 seconds before expiry.** The mandatory refresh runs at this point. If its exchange fails, the result is an error, since the cached token is too near its end to be safe.

For the 2,000-second token above, the advisory refresh falls 1,880 seconds after minting and the mandatory one at 1,970 seconds.